The team behind a hardware store's chatbot uses Claude Haiku 4.5 and sends every response back in full. They notice that the reasoning from a stock lookup stays in the context while tools are running, then disappears when the shopper types a new question.

This is the default for that model on the Claude API. Claude Haiku 4.5 keeps only the thinking blocks (the blocks holding Claude's reasoning) from the turn in progress. Claude Sonnet 4.5, Claude Opus 4.1, Claude Opus 4 and Claude Sonnet 4 do the same, on platforms that still serve them.

The trigger is a user message that isn't a tool result. A message carrying the stock lookup's result leaves the blocks in place, while the shopper's next question causes the earlier ones to be stripped. To change this default, the team can use thinking block clearing, which works in either direction.